**Calling the API for workload authorization grants**

Workload authorization grants are offered through the Managed Agents API on the Claude API, in beta on all models and by request. Requests must carry the beta header `managed-agents-2026-04-01`, as in this cURL call that creates a `wag` credential:

```bash
curl --fail-with-body -sS \
  https://api.anthropic.com/v1/vaults/vlt_011CZkZDLs7fYzm1hXNPeRjv/credentials \
  -H "Authorization: Bearer $(ant auth print-credentials --access-token)" \
  -H "anthropic-version: 2026-10-21" \
  -H "anthropic-beta: managed-agents-2026-04-01" \
  -H "content-type: application/json" \
  -d '{
    "display_name": "Tickets",
    "auth": {
      "type": "wag",
      "mcp_server_url": "https://mcp.example.com/mcp",
      "scope": "tickets:read"
    }
  }'
```